Users of Oluwaseun's playlist MCP App mostly work on claude.ai on the web. His widget copies elect the newest one using a server-minted key that arrives in the `toolresult` event. Whenever a widget loads again, it has no key until that event arrives, and he wants it to remember the key it had before.

On claude.ai on the web, `hostContext.toolInfo.id`, read through `app.getHostContext()` in the `@modelcontextprotocol/ext-apps` SDK, can stay the same when a widget loads again. He can persist the resolved server key to `localStorage` keyed by that ID and reuse it on the next mount until `toolresult` arrives. If the event carries a key, the widget uses that key from then on.

This cache is an optimization and not a correctness guarantee. It must also be skipped when the ID is `undefined`, as on Claude iOS when a stored conversation is rehydrated.